Rehearsing a difficult emotional interaction, holding a mental health support conversation, handling a customer service interaction, receiving AI tutoring, and talking with a personal digital assistant are all use cases for the same product. Anthropic's customer case study lists them for EVI, the Claude-powered voice-to-voice AI platform built by Hume AI.